**Finding where something sits in an image with the Claude API**

An OCR pipeline has to know where the text blocks are, a form extractor has to find each field, and a chart parser has to pick out individual chart elements. The same need appears when software must find a UI component in a screenshot. All of these jobs act on one part of an image, and Claude's vision capability covers them: it locates and labels image regions and reports each position as a point or as a bounding box, the rectangle around the element.